**What users need to run Claude Code through a cloud provider**

A team member who will reach Claude through the organization's cloud provider needs an installation of Claude Code, a set of environment variables, and directions for generating cloud credentials. The administrator supplies the variables and the directions after completing the provider's own setup steps. This sequence is the team setup for cloud provider authentication in Claude Code, and it applies to Microsoft Foundry, Amazon Bedrock and Google Cloud's Agent Platform alike.